A boutique owner remembers that a linen jacket used to cost more, and she wants the post to show the old price next to the new one, perhaps with a percentage off.

Her memory is not enough under the social-content-engine skill in Anthropic's small-business plugin. For Shopify products, the field `variants[].compare_at_price` is the only source for a "was / now" claim. Claude may say "was X, now Y" only when two conditions hold: `compare_at_price` exists, and it is higher than `price`. If the jacket has no such value, or the value is not higher than the current price, the claim stays out of the post. The skill also tells Claude never to compute a discount percentage that Shopify did not imply. These rules follow from the skill's view that a wrong price in a public post is the most expensive error it can make.